An error tracker at a pet food brand would page someone whenever the Claude upload and prompt checker met a value missing from its lookup tables. The developer wants each miss to resolve quietly instead.

The checker is an AI security server for Inference hooks, which only Claude Enterprise organizations have. The protocol assigns a fixed fallback to four kinds of unrecognized value:

| Unrecognized value | Treat as |
| --- | --- |
| New `source.client` value | `null` |
| `reason` value | `null` |
| `type` of a `sensitivity_labels` object | `not_checked` |
| `type` of a `content` object | `not_sent` |

Normalizing right after parsing lets the existing rules run unchanged: an unfamiliar `content` object follows the `not_sent` path, and an unfamiliar `sensitivity_labels` object follows the `not_checked` path. The server then returns its verdict as usual, since an unrecognized type or field is never grounds for rejecting a request.